**Q: People keep saying high-risk AI in Europe needs a human involved. What does that mean concretely, and does anything continue once the system is live?**

Anthropic's Enterprise AI Transformation Guide for Life Sciences calls this human oversight, one of the EU AI Act's requirements for systems classified as "high-risk." The oversight must be built into the architecture so that people can interpret outputs, can override them when needed, and are trained to do so. Obligations do continue after go-live: the guide says robustness, accuracy and cybersecurity must be appropriate to high-risk systems, with monitoring after deployment. It frames these requirements for organizations operating in Europe or serving European patients.